**Q: On call tonight. What counts as an MCP tunnel breach on Claude Platform, and what's the sequence?**

Start the procedure if you believe any of three things has been compromised: the tunnel token, the TLS keys, or the proxy host. Suspicion is enough. Work through six steps in this order:

1. Stop the tunnel stack.
2. Detach the upstream MCP servers (the ones behind the tunnel).
3. Archive the tunnel, which invalidates its token and detaches its domain.
4. Report the suspected compromise to Anthropic support.
5. Rotate downstream credentials: re-provision a fresh tunnel and rotate OAuth tokens the affected servers issued.
6. Review proxy, cloudflared and MCP server logs before restoring service.

This applies to MCP tunnels on Claude Platform, a research preview. Claude Enterprise has a separate procedure for a compromised tunnel.